**Two Families of Success Criteria for Ticket Routing with Claude**

A team that plans to route customer support tickets with Claude should settle on its definition of success before deployment. That definition is best written together with the support team, and each criterion needs a measurable benchmark, threshold, or goal.

The criteria fall into two families. One family applies when a large language model (LLM) does the routing: classification consistency, adaptation speed, multilingual handling, edge case handling, bias mitigation, prompt efficiency, and explainability. The other family is useful for any routing system, LLM or not, and includes routing accuracy, rerouting rate, customer satisfaction (CSAT) scores, and cost per ticket.

Routing accuracy, from the general family, is the share of all tickets that reach the right team or individual on the first try. Industry benchmarks often put the goal at 90–95 percent, though the figure can shift with the complexity of the support structure.

Classification consistency, from the LLM family, asks a different question: do similar tickets get the same classification over time? Reliable routing depends on it. The measurement is a set of standardized inputs sent to the model periodically, and the target rate is 95 percent or higher.

The explainability score also belongs to the LLM family. It rates how good and how relevant Claude's explanations of its routing decisions are. Human raters can grade each explanation on a scale, for example 1 to 5, and the goal on that scale is an average of 4 or above.